Codacy is a plugin listed in the Claude marketplace, built for use with Claude Code. It supplies a set of Codacy skills, and its listing names three jobs for them: querying issues, enriching code reviews, and configuring Codacy for a project. The listing describes the plugin in one line as "Codacy skills for Claude Code: query issues, enrich code reviews, and configure Codacy for your project."